A patent landscape agent gathers findings through many tool calls, lets old results be cleared from the conversation, and mixes two kinds of tools. Its developer is writing a pre-migration checklist for Claude Opus 5.6 and wants the items that error logs could miss.

Two checks apply. The first concerns context editing, the beta feature that can clear old tool results. Claude Opus 5.5 receives a warning before the clearing; Claude Opus 5.6 receives none. The developer should confirm that the agent saves the results it needs in time. The second concerns the tool loop. Claude Opus 5.6 calls server tools and client tools within the same response more often than Claude Opus 5.5 does. Since this agent uses both kinds, its loop should be checked against responses that contain both.